# Worked example: one express admin setup exchange

This walkthrough follows an administrator enabling Enterprise Managed Auth (EMA, on Claude Team and Enterprise plans) for a connector whose authorization server publishes the issuer `https://auth.example.com`. Express admin setup registers a trusted issuer of identity assertions for the customer's workspace, their tenant in the product.

**Redirect.** The administrator approves the consent screen for `ema_issuer:manage`. The server redirects to Claude with `iss` set to `https://auth.example.com`, the `issuer` in its metadata, as RFC 9207 describes. It does so on all redirects, and its metadata has `authorization_response_iss_parameter_supported` set to `true`.

**Token response.** Claude exchanges the code and receives:

```json
{
  "access_token": "setup-access-token",
  "token_type": "Bearer",
  "expires_in": 300,
  "scope": "ema_issuer:manage",
  "ema_setup_endpoint": "https://auth.example.com/ema/trusted-issuer"
}
```

No refresh token appears. The `ema_setup_endpoint` URL uses `https` and sits on the issuer's origin; the origin of the token endpoint or MCP server would also qualify.

**Setup call.**

```http
PUT /ema/trusted-issuer HTTP/1.1
Host: auth.example.com
Authorization: Bearer setup-access-token
Content-Type: application/json

{"ema_issuer": "https://identity.anthropic.com/issuers/<issuer-id>"}
```

Before storing anything, the endpoint confirms that the token includes the scope, that the approver is an administrator of the workspace, that no other customer's workspace already registered this issuer, and that it passes the admin settings checks. The URL qualifies as a Claude issuer: `https`, exact host `identity.anthropic.com`, path `/issuers/<issuer-id>`. If the workspace had single sign-on, the issuer URL of the identity provider account it signs in through would be accepted too. Anything else gets refused despite the approval.

**Result.** The issuer becomes the workspace's sole trusted issuer, EMA turns on, and because this product uses tenant IDs, it replies:

```json
{"aud_tenant": "your-tenant-id"}
```

Where a product allows several issuers, the administrator adds further ones in its admin settings.